**One long session, two very different jobs: can I rotate the base prompt?**

*Experienced with chat APIs where I rebuild the system prompt on each call. In Claude Managed Agents I want a research prompt for the first half of a session and an editing prompt for the second. Possible?*

Replacing the base prompt mid-session is not possible. System-level instructions come from two places. The `system` field on the agent definition is the top-level system prompt, and it is fixed for the session's lifetime. The `system.message` event adds to the session's system context as a `role: "system"` turn and leaves the top-level prompt in place. For your case, keep `system` to instructions that hold for both halves, then send a `system.message` describing the editing role when that phase begins. The event requires a supported primary model; Claude Sonnet 5, for example, is not supported.